**Reference Sheet: Tools in the BrowserStack Plugin for Claude**

The BrowserStack plugin, listed in the Claude marketplace as mcp-browserstack-com, is meant for planning, running, debugging, and fixing web and mobile tests. A tool is a named action that a connected AI system can call through the plugin. The marketplace listing gives the tools in alphabetical order; sorting them by purpose produces three groups and one remaining entry.

**Test management.** This is the largest group, with twelve tools. Four of them have names that begin with "create": createProjectOrFolder, createTestCase, createTestRun, and createLCASteps. One, addTestResult, adds a result. Two retrieve plans: getTestPlan and getSubTestPlan. Five return lists: listFolders, listSubTestPlans, listTestCaseTemplates, listTestCases, and listTestIds.

**Accessibility.** Four tools fall here. They are accessibilityExpert, fetchAccessibilityIssues, and a pair dealing with authentication configuration, createAccessibilityAuthConfig and getAccessibilityAuthConfig.

**Builds and debugging.** Seven tools concern builds and failures. getBuildId and listBuildId deal with build identifiers. getFailureLogs, fetchRCA, fetchBuildInsights, fetchAutomationScreenshots, and fetchSelfHealedSelectors retrieve information used in diagnosing problems.

**Other.** The listing also includes help-asset-upload. It is the only name in the list written with hyphens; every other tool uses camel case, with a capital letter starting each word after the first.